**Q: Is there a pre-flight checklist before migrating a claude.ai MCP tunnel left over from the research preview?**

Yes, and the tunnel keeps working while you go through it. In Claude Enterprise, check four things before you follow any migration steps:

1. **Access:** confirm that your organization has access to MCP tunnels, because research preview access doesn't carry over.
2. **Tunnels API key:** if the install used one, have an Owner revoke it before you start.
3. **IP allowlist:** it applies to connect tokens, so an install that uses one needs an entry.
4. **Beta token:** on release 3.0.0 or later, don't rotate it for an upgrade, since that disconnects the tunnel clients using it.

After that, pick the migration path that matches what the tunnel's page shows in **Organization settings > Tunnels**.